Where should tuning begin for thinking depth, latency and cost on Claude Fable 5.2, given that adaptive thinking is always on? The starting point is the API default, `high`, out of five supported levels. Above it, gains are uneven and depend on the task, so `xhigh` is meant for the toughest long-running agentic and coding jobs with a measured improvement. Below it, `medium` and `low` are appropriate when evals confirm quality stays intact. This advice covers Claude Mythos 5.2 too, and the setting being tuned is the effort parameter.